**Filling in a vendor fact sheet for Claude Managed Agents**

*My lead wants three lines for our wiki: release stage, beta header value, retention status. What do I write?*

For release stage, write beta. Claude Managed Agents has that status on all four platforms that offer it: the Claude API, Amazon Bedrock, Claude Platform on AWS, and Claude Models on Google Cloud (Anthropic managed).

The beta header value is:

```
managed-agents-2026-04-01
```

On retention, the feature is not eligible for zero data retention (ZDR). One exception exists, which is self-hosted Managed Agents under Legacy ZDR. Sessions are stateful resources, so their transcripts persist until you delete them.